**Most of my team's real discussion happens down in the replies, not in the main channel. My understanding is that the Slack plugin's channel summary is supposed to pick those up too. Have I got that right?**

You have. The `summarize-channel` command in the partner-built Slack plugin (in Anthropic's repository anthropics/knowledge-work-plugins) has a step dedicated to threads. After reading the channel's recent messages, Claude is told to use the `slack_read_thread` tool on any message that has a thread with replies and to read that thread's contents. The stated reason is "so the summary captures threaded discussions." The condition is that the thread has replies, and the step covers every such message among the ones that were read.